**Text sitting in a Ruby variable, no file on disk. How does it get a name and a type when uploaded to Claude?**

You supply both yourself. For data that is already in memory, the Anthropic Ruby SDK's `Anthropic::FilePart` takes the content as its first argument, followed by `filename:` and `content_type:`. The result goes into the `file:` argument of `client.files.upload`, which sends it to the Claude Files API.

```ruby
content = "Release checklist: tag the build, update the changelog."

file = client.files.upload(
  file: Anthropic::FilePart.new(content, filename: "notes.txt", content_type: "text/plain")
)
```

Here the upload is named `notes.txt` and typed as `text/plain`. The Files API has left beta, so the call carries no beta header, provided that your Ruby SDK is version 1.64.0 or later.